For a weekend hackathon, a student wants a throwaway Python script that names fantasy creatures with Claude, billed to the club's AWS account. Setting up request signing on a borrowed laptop feels like too much, and a single secret string would do.

Claude Platform on AWS accepts an API key instead of SigV4 (AWS request signing), an option intended for local development and scripts. The key is generated in the AWS Console and supplied either through the `ANTHROPIC_AWS_API_KEY` environment variable or at client creation:

```python
from anthropic import AnthropicAWS

client = AnthropicAWS(api_key="YOUR_KEY", aws_region="us-west-2")
```

Other SDKs spell `api_key` differently: `apiKey` in TypeScript and PHP, `APIKey` in Go, `.apiKey()` in Java, `AwsClientOptions.ApiKey` in C#, and `Auth::ApiKey` in Rust. The IAM principal behind the key needs the same permissions as a SigV4 caller, plus the `aws-external-anthropic:CallWithBearerToken` action.